**`share-content-change` and `share-content-dimension-change`**

`share-content-change` is an event in the Zoom Video SDK for Web that fires when the person sharing switches to another window or tab, and its payload is `{ userId }`. The similarly named `share-content-dimension-change` fires when the resolution of the share changes, with the payload `{ width, height, type }`. Both appear in the key events table of the screen-share guide in the partner-built Zoom plugin (anthropics/knowledge-work-plugins).

```javascript
client.on('share-content-change', (payload) => {
  console.log('Share content changed for user:', payload.userId);
});

client.on('share-content-dimension-change', (payload) => {
  console.log('Share dimension:', payload.width, 'x', payload.height);
});
```